**Timeline of one Zoom device authorization**

This illustrative timeline follows a kiosk through Zoom's Device Authorization Flow, in which a user approves a browserless device from a phone or computer. It uses the sample values and polling logic of the OAuth flows guide in the partner-built Zoom plugin.

**Start.** The kiosk calls Zoom's `/oauth/devicecode` endpoint and receives `device_code`, `user_code`, `verification_uri`, `expires_in` and `interval`. The sample has a `user_code` of `ABC-DEF`, a `verification_uri` of `https://zoom.us/activate`, an `expires_in` of 900 seconds and an `interval` of 5 seconds.

**On screen.** The kiosk tells the user where to go and which short code to enter. It opens no browser, because the user visits the address on another device.

**First polls.** The kiosk asks Zoom's token endpoint for tokens. While the user has yet to approve, the answer is the error `authorization_pending`. The plugin's code finds it in `error.response?.data?.error` and uses `setTimeout` to try again at the current interval, here 5 seconds.

**A request to slow down.** Suppose one poll returns `slow_down`. The kiosk lengthens its interval by 5 seconds, which the example writes as `currentInterval += 5000`, and carries on polling, now every 10 seconds.

**Ending one: approval.** The user enters the code and clicks "Allow", and a poll then returns an access token and a refresh token.

**Ending two: expiry.** A device code lasts 15 minutes, so the user has to finish quickly. Past that point, polling returns `expired_token`, and the kiosk must restart the flow from the beginning.